**Q: What arguments does `/author-commerce-evals` take?**

The `/author-commerce-evals` command, part of the commerce-builder Claude Code plugin in anthropics/commerce-agents, builds eval suites for shopping and merchant agents. It accepts `design`, `author`, `ci`, or the name of a flow or dataset. With `design` it runs all of Steps 1 to 4: fix the case schema, build the runner, author the first cases, and then run, gate and iterate. With `author` it runs only Step 3, writing cases, and with `ci` only Step 4, the run, gate and iterate step.

```
/author-commerce-evals design
/author-commerce-evals author
/author-commerce-evals ci
```

When the job is unclear from what you typed, the command tells Claude to ask you.